**My file expired two days ago but it still shows up when I list files in Claude's Files API. Is that a bug?**

It's expected. After a file reaches its `expires_at` time, its metadata remains readable at `GET /v1/files/{file_id}` for up to 30 days, showing an `expires_at` in the past. During that same window the file keeps appearing in list responses.

Being listed therefore doesn't mean a file is usable. To hide expired files in your app, compare each file's `expires_at` with the current time and filter out those that have passed. A `null` value means the file has no expiration.

If you'd prefer not to wait out the 30 days, call `DELETE /v1/files/{file_id}` on the expired file, which removes its metadata immediately.